The communications manager at a university administers its Contentful space but has never written a line of code. When a colleague asks him to change what an AI assistant is allowed to do there, he assumes he will need to file a ticket with engineering.

He does not need a programmer for this. The Contentful Remote MCP App includes an Admin Dashboard, which the Contentful MCP listing in the Claude marketplace describes as "A simple, purpose-built UI for space administrators to review and update tool permissions without touching code."

Tool permissions here means which Contentful tools are available to AI clients. After the app is installed, he opens the dashboard, reviews the current permissions and updates them himself, toggling individual tools on or off.